**`entry.uuid` in a `SessionStore` adapter**

`entry.uuid` is the field to deduplicate on when you implement `append()` for a Claude Agent SDK `SessionStore`, the adapter that mirrors transcripts to your backend. The SDK retries a rejected batch, and the retry can re-deliver entries that already landed. Skip an entry whose `uuid` is already stored for that key, and keep every entry that has no `uuid`. In this TypeScript fragment from inside `append()`, `storedUuids` is your own set of UUIDs already saved for the key:

```typescript
const toWrite = entries.filter(
  (entry) => !entry.uuid || !storedUuids.has(entry.uuid),
);
```